An operations engineer builds a dashboard around an agent written with the Python Claude Agent SDK. She wants her own code to react at three moments: when the agent emits a notification, when it starts a helper agent, and when a permission is requested.

Hooks, which are callbacks tied to named events in a session, cover this. Version 0.1.29 of the Python SDK added three hook events that match her list:

- `Notification` handles notification events, with `NotificationHookInput` and `NotificationHookSpecificOutput`.
- `SubagentStart` handles subagent startup, with `SubagentStartHookInput` and `SubagentStartHookSpecificOutput`.
- `PermissionRequest` handles permission requests, with `PermissionRequestHookInput` and `PermissionRequestHookSpecificOutput`.

She upgrades to 0.1.29 or later, writes one callback per event, and uses each event's input and output types for what the callback receives and returns.